A developer at a furniture manufacturer is sketching an admin portal and has drafted a nightly mirror of every Claude event, chat and transcript into a company database, just in case.

A Compliance API integration needs its own archive only when data must outlive retention or deletion. Export when:

- The audit or legal-hold horizon for activity metadata or local session transcripts (sessions on users' machines) exceeds 6 years.
- The content-retention policy is shorter than the eDiscovery horizon.
- Local transcripts must outlast a finite custom conversation retention period.
- Chat content or remote (cloud) session transcripts must survive deletion.
- Claude Tag session transcripts must be kept, since they are deleted with their channel or Slack workspace.
- A workflow might hard-delete content through a `DELETE` endpoint.

If none applies, the portal should drop the mirror, retrieve data directly from the Compliance API on demand, and avoid maintaining a parallel copy.